**Q: "Expression" in the Creative Value Lens just means the artist getting their feelings out, right?**

The definition points somewhere else. In the Creative Value Lens, taught in Claude Academy's AI Fluency for Creative Work course, Creative Expression is the experience the work produces. So when you rate Expression for a song you wrote, the thing to describe is the experience that song creates, which is a different question from what you felt while writing it. Expression is one of three kinds of value the lens names. The other two are Human Connection, the relationship the work facilitates, and Distinctiveness, what makes the work unlike any other.